**Q: I thought Claude Desktop on Bedrock only took a bearer token or an AWS profile. Our team signs in with AWS SSO, so are we stuck?**

No, that view is out of date. Claude Desktop v1.6259.0 (2026-05-05) added four string MDM keys for AWS SSO with Bedrock: `inferenceBedrockSsoStartUrl` for the start URL, `inferenceBedrockSsoRegion` for the SSO region, `inferenceBedrockSsoAccountId` for the account ID, and `inferenceBedrockSsoRoleName` for the role name. Those names apply to plist or registry deployment. In JSON, which serves local-file or bootstrap remote configuration, the four values sit under `inference.credential` with shorter names:

```json
{
  "inference": {
    "credential": {
      "ssoStartUrl": "<string>",
      "ssoRegion": "<string>",
      "ssoAccountId": "<string>",
      "ssoRoleName": "<string>"
    }
  }
}
```

The account ID is a string too, so put it in quotes.